**Q: I administer Claude Code and assumed server-managed settings always take effect on their own. Now a sandbox proxy change is waiting for approval. What triggers that?**

Claude Code 2.1.251 (August 28, 2026) made certain server-managed settings require approval before they apply. Four kinds were covered:

- settings that terminate sandbox TLS
- settings that route sandbox traffic through your own proxy
- settings that inject credentials
- settings that weaken sandbox isolation

Your proxy change falls under the second kind. The same release improved the managed settings approval dialog so that it listed only the settings that had changed since the last approval.